**Comparison: Qonto's operator agent, analyst agent and MCP server**

Customers of Qonto, the business banking and bookkeeping platform, can put Claude to work on their finances in three ways, as described in Anthropic's customer case study. Two are agents that Qonto built into its app, one for each of two user goals. The third is a Model Context Protocol (MCP) server.

| | Operator agent | Analyst agent | MCP server |
|---|---|---|---|
| Purpose | Save time on admin and finance tasks | Turn Qonto data into insight | Let customers build their own tools |
| Method | Routes each request to a specialized agent scoped to that task, which handles it end to end | Answers questions about past and present transactions | Connects a customer's Qonto data directly to Claude |

The operator takes the high-frequency work. Given 15 or 20 pay slips dragged into Qonto, it prepares what Qonto calls a "bulk transfer," which waits for one final review before sending. Given a CSV of clients, it drafts every invoice.

For the analyst, Allison Pianpanya, Staff Product Marketing Manager for Qonto's AI Lab, cited a user who rebuilt four years of cash flow from a single conversation. He identified tax credits, categorized grants and got a detailed breakdown of his expenses without opening a spreadsheet.

With the MCP server, the customer is the builder. Qonto reported that some customers created subscription-audit dashboards, and that one user, within weeks of launch, built live cash, burn and runway indicators after sorting flows across eleven business categories. Another user told Qonto that Claude turns a meeting transcript into a Qonto quote, sent to the client.